**Q: OAuth is failing somewhere when I connect with mcpdo and I can't tell which step. Any tracing?**

Add `--oauth-debug` to `connect` in `mcpdo`, the experimental MCP Inspector connection client:

```bash
mcpdo connect my-server --oauth-debug
```

Each OAuth step prints to stderr in the Inspector CLI's `[oauth]` trace format, with tokens, codes and secrets redacted.

The flag has two caveats. The sign-in runs in the foreground before the background daemon dials the server, so the command blocks even without a TTY, which matters if a script or agent runs it. The trace also covers `connect` only; a token refresh the daemon makes later isn't traced.